Exposure, in a Claude API preserved-thinking report, describes how much thinking the application's production traffic actually carries and replays. On models with preserved thinking, such as Claude Fable 5.1, a history edit invalidates only the thinking blocks that follow it. If real traffic holds little thinking, few breaks will show up, and the report should state this as a finding about low exposure. It does not count as a pass for the harness, the code that builds the requests.